**Q: Headline numbers from Medgate's Claude Code pilot?**

Anthropic's case study reports four results that the telemedicine provider Medgate achieved with Claude Code during its three-month pilot phase:

- Test case development was up to 80% faster.
- Delivery time fell by 50-99% for some development features.
- Bug resolution was 90% faster through automated root cause analysis.
- Code quality improved by 50% with AI-enhanced reviews of pull requests (PRs), the proposed code changes that are checked before merging.

Two of these carry qualifiers. The test case figure is stated as "up to" 80%, and the 50-99% delivery reduction applies to some features, not all of them. The pilot involved four teams and approximately 15 engineers.